Seat availability checks in a concert-ticketing assistant are unpredictable. The code answers Claude's call with "checking", and sometimes the venue replies so fast that a second answer is appended before Claude has responded to the first. The request is refused.

With async tools on the Claude Messages API, this is the 400 error `each tool_use must have a single result`: two results for one call have no response from Claude between them. Here the older one is the call's first running result (`status: "running"`), so the fix turns on the newer one.

If the newer result is final, such as the list of open seats, replace both results with the newer one alone. If the newer result is running too, such as "two of five sections checked", remove it, keep the first running result, and send that output after Claude's next response.